Aiko leads two teams, one running a remote MCP server and one building a desktop client. Each team says it should wait for the other before doing anything about automatic discovery, and her roadmap has stalled.

SEP-2127 (created 2026-01-21, now Final) gives her an order of work for MCP Server Cards, the public metadata documents that describe a remote Model Context Protocol server:

1. Phase 1 (optional): servers begin exposing cards without requiring client support.
2. Phase 2 (recommended): clients fetch cards for enhanced discovery and pre-connection validation.
3. Phase 3 (future): the ecosystem builds tooling around cards for registries, security scanning and automated discovery.

Aiko's server team can therefore publish its card right away, since no client change is needed. The client team can add card fetching on its own schedule.